Automatic continue is the Claude Code behavior that resumes a task after a claude.ai usage limit stops Claude mid-task. Claude Code waits in the open session and picks the task back up on its own once the limit resets. During the wait, the bottom of the session shows:

```text
Usage limit reached · limit resets 3:45pm
Continuing automatically at 3:45pm · esc to cancel
```

Keep the session open. The feature is on by default in interactive sessions signed in with a claude.ai subscription and requires Claude Code v2.1.234 or later.